**Autocomplete shows no `results` on batches**

*My editor won't suggest `results()` after `$client->messages->batches->` in the Claude PHP SDK. From memory that's how you collect Message Batch output. Is my IDE index stale?*

Your IDE is right and your memory is off: `results()` doesn't exist on `$client->messages->batches`. The PHP SDK has exactly one method that returns batch results, `resultsStream()`, and you call it with the batch's ID. It yields one entry at a time to a `foreach` loop:

```php
foreach ($client->messages->batches->resultsStream($batch->id) as $entry) {
    echo $entry->customID, ' => ', $entry->result->type, "\n";
}
```

Call it after polling `$client->messages->batches->retrieve($batch->id)` until `processingStatus === 'ended'`. The beta namespace, `$client->beta->messages->batches`, uses the same names, so `resultsStream()` is the method to call there too.